# Four mistakes in a weekly spend-spike report

A spike report lists Claude Enterprise members whose spend rose sharply from one week to the next. It starts from this Python SDK query to the cost endpoint of the Usage and Cost Analytics API, made with an Admin API key that has `read:analytics`:

```python
import anthropic

client = anthropic.Anthropic()

cost_rows = client.beta.organization.analytics.cost.list(
    starting_at="2026-06-09T00:00:00Z",
    ending_at="2026-06-23T00:00:00Z",
    time_bucket_width="1d",
    actor_types=["user_actor"],
    group_by=["actor"],
    limit=1000,
)
```

**Expecting fourteen rows for everyone.** With `time_bucket_width="1d"`, a member has a row for each day with usage. Split the two weeks by each row's `starting_at` date rather than by counting rows.

**Reading one page.** This API and the Spend Limits API both paginate with an opaque cursor. Set `limit` explicitly and continue through all pages, or some members' daily series will be incomplete and the weekly sums too low.

**Misreading the row.** `cost.amount` is expressed in minor units, such as cents, of that row's `cost.currency`. Group rows by `group.actor.user_id`; `group.actor.email_address` is also present for identifying the person.

**Trusting the final day.** Cost for recent days can still change, and the last day might be partial. Moving both `starting_at` and `ending_at` 1 day earlier leaves that day out.

With those fixed, the method is short. For each member, total the latest 7 days and the 7 days before them, and flag anyone whose recent week exceeds the earlier week by your chosen multiple, for example three. Then adjust the cap with `POST /v1/organizations/spend_limits`, which needs `write:spend_limits` and is available to Claude Enterprise organizations only, or contact the member.